Dmitri leads a small backend team whose largest customer wants its staff signed in to the team's Claude connector without any approval screens. He needs to break the request into tickets for the next sprint.

The work is support for Enterprise Managed Auth, which Claude calls auto-connect and offers on Team and Enterprise plans. It has five steps:

1. Accept and validate identity assertions at the authorization server. An identity assertion is a signed JSON Web Token that Claude exchanges for an access token.
2. Let customer administrators register a trusted issuer of those assertions.
3. Add express admin setup, which is recommended.
4. Test the implementation.
5. Declare support on the connector directory listing.

Dmitri notes one condition on the last ticket: Anthropic marks only Verified listings as supporting Enterprise Managed Auth.